Meetings at a moving company keep circling one question about the plan to connect Claude to the crew-scheduling service: make the certificates in-house, or let the install do it? A developer proposes settling it with a checklist.

For an MCP tunnel in Claude Enterprise, four questions decide between your own certificates and a setup token:

1. Is it impossible to give the deployment a setup token or access to `api.anthropic.com`?
2. Must the key of the certificate authority (CA) stay out of the deployment?
3. Is the rollout done with `kubectl apply` or Kustomize?
4. Should several clusters share one CA?

A yes to any of them means your own certificates. A yes to question 2 or 3 also requires your own server certificate for the proxy of the tunnel stack, the deployed software. Four noes mean a setup token, with which the stack's setup component creates and adds the CA.